**Q: I'm new to the Zoom plugin for Claude and want to put Zoom meetings inside an iPhone app. There seem to be a lot of iOS files in there. Where do I start reading?**

Open the page titled "Meeting SDK (iOS) Pointers", which is `references/ios.md` inside the meeting-sdk skill. That skill belongs to the partner-built Zoom plugin in Anthropic's knowledge-work-plugins repository on GitHub. The page is meant as a quick starting point for questions about the iOS Zoom Meeting SDK, something to read before you move on to the deeper iOS references. Its first instruction, under "Start here", points you to the iOS skill file at `../ios/SKILL.md`. So the order is the pointers page for orientation, then `../ios/SKILL.md`, then the more detailed iOS material.